**Ask for a contact address when the domain is an Apple relay**

An address ending in `private.icloud.com` or `privaterelay.appleid.com` is an Apple relay, and an app's mail might never reach it. Apps using signing in with Claude, which is in beta, can receive such an address because it may be the one on the person's Claude account. The fix is to request a contact address from the person. The account address comes from the ID token's `email` claim, present only if the authorization request had the `email` scope.